Sending the beta header `advisor-tool-2026-03-01` is the condition for using one particular server tool on the Claude API: the advisor tool. A request that uses it carries that header and declares an entry with `type` `advisor_20260301` in the `tools` array. As with every server tool, Anthropic's infrastructure runs the calls, and the application does not execute them.